**Working from Mexico, Canada or the United States**

A team with one colleague in Mexico, a second in Canada and a third in the United States has every member in a place where Claude is accessible. No one in that group is outside the supported area, since all three countries are named among the locations that the Claude Help Center publishes for Anthropic's Claude.